A clinical pharmacology fellow wants to know whether a gene is tied to how patients respond to a drug, and whether adverse events have been reported for that drug. Claude Science, Anthropic's agentic research app, has two pharmacology and safety skills for these questions. Its database skills are pre-built Python code that, if enabled, lets Claude query an open scientific database and return results with provenance.

The first, `clinpgx-database`, queries ClinPGx (PharmGKB) and suits pharmacogenomic questions about gene–drug interactions, CPIC dosing guidelines or allele function. The second, `fda-database`, searches openFDA for adverse event reports, recalls, drug labels, device 510(k)/PMA records or UNII identifiers.

She asks in plain language, and Claude writes and executes the queries. Because skills run code rather than retrieve documents, Claude can chain the ClinPGx lookup and the openFDA search inside a single analysis.